**Sizing alternatives against the whole household in the alts-brief skill**

A client's private equity or private credit positions mean little until they are set beside the rest of the portfolio. The alts-brief skill in Anthropic's Claude for Financial Advisors plugin handles this in Step 2, which reads the firm's portfolio platform: Orion Connect, Addepar or Envestnet. The step pulls total liquid or investable assets, the current cash balance, the percentage target for alternatives in the client's investment policy statement (IPS) or model, and household assets under management (AUM). The balances, the IPS target and household AUM are taken at the latest values the platform reports.

For the target, the skill instructs Claude to check the connected platform first and to cite it when it exposes target allocations or IPS bands. Some platforms hold targets without surfacing them. When nothing comes back, Claude asks the advisor for the target or accepts a pasted IPS, and the brief states whether the number came from the platform or from the advisor. The stated reason is that a target supplied from memory carries different weight than one read from the system of record.

The same preference governs the allocation percentage. If the platform reports allocation or exposure percentages, the brief uses and cites them instead of adding an alts net asset value (NAV) to a liquid balance by hand. The two may be valued as of different dates, and the skill calls the platform-computed percentage the defensible number. When figures must be combined, whether a NAV with a liquid balance or one fund's NAV with another's for an alts total, the brief names the values and as-of dates and presents the result as approximate. Where the dates differ, the result is called an estimate valued as of different dates, never a value at one date.